**If `repos_truncated` isn't `true`, is the whole `github_access_changes` item complete? (Claude Tag Bundle events.)**

That flag covers only part of the item. In the Activity Feed's `ccr_agent_proxy_profile_updated` event for a Claude Tag Bundle, each item has two separate cut-off flags:

- `repos_truncated` is `true` when a long list of write access changes was cut.
- `read_only_repo_ids_truncated` is `true` when a long list of read-only changes was cut.

The read-only changes are GitHub IDs: `read_only_repo_ids_added` for repositories that became read-only and `read_only_repo_ids_removed` for those that stopped being read-only. Check both flags before treating an item's lists as uncut. The Claude Tag API is in beta and available to Claude Enterprise organizations only.